**My network rules accept only IPs. How do I allow a hostname?**

Look the hostname up when the container starts. If Claude's job involves only `example.com`, resolve that name at startup, permit connections to its addresses, and leave hosts the job doesn't need blocked. Restricting outbound connections to task-required hosts is one part of the egress policy, the network-enforced rules recommended for a container that runs the browser for the browser toolset. That toolset is a beta feature of the Anthropic SDKs for Python and TypeScript.